**Overheard while pairing: reading an agent's reply**

Tomás had sent a message to a Claude Managed Agents session with the `ant` CLI and wanted the answer in a form he could paste into a ticket.

**Tomás:** I ran `ant beta:sessions:events list` and got a browsing interface.

**Wen:** That's the interactive explorer. List commands open it by default in a terminal. Add `--format auto` and the results are printed.

**Tomás:** And what goes in `--session-id`? I nearly pasted the agent ID.

**Wen:** Use the `id` from the JSON that `ant beta:sessions create` returned. Ours is `session_01JZCh78XvmxJjiXVy3oSi7K`. The `send` and `stream` event commands take the same value. Once the agent has replied, run this:

```bash
ant beta:sessions:events list \
  --session-id session_01JZCh78XvmxJjiXVy3oSi7K \
  --type user.message \
  --type agent.message \
  --transform 'content.0.text' \
  --raw-output \
  --format auto
```

**Tomás:** Now I see my question, then the agent's answer, as plain text. Is that every word of each message?

**Wen:** Not necessarily. `content.0.text` selects the text of the first content block only. Each `--type` names one event type to include, which is why the flag appears twice.

**Tomás:** Suppose the agent stalls and I want a diagnosis, not a transcript.

**Wen:** Ask Claude Code. With `ant` installed and authenticated, you can tell it to pull the events for a session and say where the agent got stuck. It runs the `ant` commands, parses the structured output and works from the results. Nobody has to write integration code for that.